A computer science student is filling a locked bitmap by hand for a video project. She is unsure how far apart rows sit in memory and whether red or blue comes first in each pixel.

The Zoom plugin's Video SDK Windows guide, in Anthropic's knowledge-work-plugins repository, handles both points when it writes into a locked 24bpp Bitmap. Row offsets use the stride from `BitmapData::Stride`, because the stride may include padding. Each pixel takes three bytes in BGR order, the bitmap's format, and every channel is clamped to 0–255:

```cpp
int stride = data->Stride;  // May include padding!
unsigned char* pixel = rgbPtr + y * stride + x * 3;
pixel[0] = (B < 0) ? 0 : (B > 255) ? 255 : B;
pixel[1] = (G < 0) ? 0 : (G > 255) ? 255 : G;
pixel[2] = (R < 0) ? 0 : (R > 255) ? 255 : R;
```

Here `data` is the result of `LockBits`, and `rgbPtr` points at its `Scan0` address.